A single request might look harmless even when it belongs to a sophisticated attack, because, Anthropic says, such attacks generally span multiple queries. Classifiers that screen requests individually were what Anthropic historically depended on to offer legacy zero data retention (ZDR) safely. Catching an attack divided among several requests, and opening a case for review, is the job of automated safety monitoring. That layer is added only in Enterprise Frontier Safeguards (EFS) ZDR, which, like legacy ZDR, also uses Claude alignment and real-time classifiers.